Delete project, `DELETE /v1/compliance/apps/projects/{project_id}` in Anthropic's Compliance API, answers a successful call with HTTP 200 and a JSON body of this form, where the two ID values are placeholders:

```json
{
  "id": "id",
  "claude_project_id": "claude_project_id",
  "type": "claude_project_deleted"
}
```

`claude_project_id` identifies the Claude project that was deleted, `id` is a deprecated field with the same value, and `type` is an optional constant confirming the deletion.